**I run a small shop and I'm curious about the review-reputation skill in Anthropic's small-business plugin. If I read its sample report top to bottom, what do I see and in what order?**

The example report, written for a sample business called Okonkwo Mechanical, has six parts. It opens with a headline rating for a 90-day window set against the prior 90 days: Google at 4.3 from 34 reviews, down from 4.6. "Sources pulled" comes next, followed by "Themes" in what customers said. After that are "Reviews needing a response," which carries draft replies, and "Quiet customers," a table of people whose gap since their last job is longer than normal for them. The final part is titled "Do these three things this week." The plugin lives in the knowledge-work-plugins GitHub repository.